**Extracting call themes when a plugin is unavailable**

Where an admin controls which plugins Claude Cowork users can add, someone may find that the sales skills have not been released to them yet. That does not block clustering call transcripts into a themes brief, since the workflow depends on nothing from a plugin. The optional add-on in question is the Sales plugin, whose 8 skills span account research, call prep, pipeline review and account health.